An accounts payable supervisor saw an AI agent handle one invoice perfectly in a demo. His team processes thousands, and he wonders whether that single success predicts anything.

Box, an Intelligent Content Management platform, measures consistency across repeated runs in its model evaluations, because customers tend to run the same task across every contract or invoice. On the same run that it grades, Box also tracks tokens, cost, time to finish and tools called. Yashodha Bhavnani, VP of AI Products at Box, said, "One run tells you what a model can do, repeated runs tell you what it will do." She added that inconsistency costs more than the bad deliverable: it costs the ability to trust the good ones. Following Box's practice, described in Anthropic's article "How to evaluate new models: four best practices from six teams," he would rerun each test and compare the results.